Priya has joined a logistics startup as its second backend engineer. Her predecessor kept a spreadsheet of the packaged capabilities the team uses with Claude, and nobody trusts that it is current. She wants to ask the API what exists instead of relying on a hand-kept file.

The Claude API has an endpoint for this, called List Skills. It is a `GET` request to `/v1/skills`:

```bash
curl https://api.anthropic.com/v1/skills \
    -H 'anthropic-version: 2026-10-21' \
    -H "Authorization: Bearer $ANTHROPIC_API_KEY"
```

The result is paginated, meaning that it arrives in pages and not necessarily all at once. The skills on the current page are in the response's `data` array, and the `next_page` field holds a token for fetching the following page. When `next_page` is `null`, Priya has seen every result and can compare the list with the spreadsheet.